Tool schemas in the Claude API double as a way to obtain structured output. A schema is the developer's specification of a tool's inputs, and when Claude calls a user-defined tool, the `tool_use` block holds the tool name and a JSON object of arguments. The schema enforces the shape of that object. This suits applications that need specific fields to process, as opposed to prose in which the same information happens to appear.